Knowing when to say "you can handle this" and when to say "loop in [X]" depends on a record of who approves what. In the commercial-legal plugin from Anthropic's claude-for-legal repository, that record comes from the approval levels given in the cold-start interview. Sorting a flagged term into the user's lane or another person's is done by `/review`, which consults the matrix. Drafting the request to the approver, from that same matrix, is the job of `/escalation-flagger`.